The Claude Academy connector, which lets Claude search and read Anthropic's free learning site, serves English-language content; Academy's translated pages aren't searched. Two filters narrow what comes back. The kind filter picks among course, lesson, tutorial, and use case. The product filter picks among Claude, Claude Cowork, Claude Code, the Claude Platform, and the other products that Academy covers.